**We want a script that shows the Information Barrier policies on our Zoom account and can add a new one. Which calls do we need?**

Use the `/information_barriers/policies` path of the Zoom Accounts API with two different methods. A `GET` lists Information Barrier policies (operation ID `InformationBarriersList`), and a `POST` creates an Information Barrier policy (operation ID `InformationBarriersCreate`).

```
GET  https://api.zoom.us/v2/information_barriers/policies
POST https://api.zoom.us/v2/information_barriers/policies
```

These are two of the five operations in the Information Barriers tag, as listed in the Accounts reference of the Zoom plugin's rest-api skill in Anthropic's knowledge-work-plugins repository. The reference advises checking the Zoom API Hub operation page for each operation's exact scopes before implementation, since scope names are defined per operation.